**Batch action (browser use tool)**

A batch action is an assistant turn that holds several `tool_use` blocks from the Claude API's browser use tool (`browser_toolset_20260801`). A model such as `claude-opus-5-6` can return one block or more in a single turn, and the response's `stop_reason` is `tool_use` in either case. A typical batch is `left_click`, then `type`, then `key`: Claude clicks a search box, enters a query, and presses Enter. Each block names one member tool, meaning one browser action for your application to run.